**Worked example: tracing permissions through a meeting follow-up**

Priya has connected her work account to Claude through the Microsoft 365 connector, and her organization has enabled the connector's write tools. She asks Claude to read a meeting transcript, save a summary in her OneDrive, book a follow-up and tell her team. Each step maps to a tool and a Microsoft Graph permission.

1. **Read the transcript.** The `read_resource` tool reads an item by URI, and its permission depends on the item. A meeting transcript needs both OnlineMeetings.Read and OnlineMeetingTranscript.Read.All. The same tool needs Files.Read.All for a file, Sites.Read.All for a SharePoint page, Mail.Read for email (Mail.Read.Shared in a shared mailbox), Calendars.Read for an event (Calendars.Read.Shared on a shared calendar), Chat.Read for a Teams chat and ChannelMessage.Read.All for a Teams channel.
2. **Save the summary.** `sharepoint_create_folder` makes a folder and `sharepoint_upload_file` creates the file, both under Files.ReadWrite.All. Despite the prefix, the `sharepoint_*` file tools also work in OneDrive wherever Priya already has edit access, because OneDrive for Business stores files in a SharePoint library.
3. **Book the follow-up.** `outlook_create_event` requires Calendars.ReadWrite. So do `outlook_update_event`, `outlook_delete_event` and `outlook_respond_to_event`, the last of which accepts, declines or tentatively accepts an invitation.
4. **Tell the team.** A post in a channel uses `teams_send_channel_message`, and an answer in a channel thread can use `teams_reply_channel_message`; both need ChannelMessage.Send. To reach one colleague in an existing chat, Claude uses `teams_send_chat_message` (ChatMessage.Send). Starting a new chat takes `teams_create_chat` (Chat.Create).